**Finding the MCP Inspector's OAuth state file**

Dara runs a build machine where the home directory is wiped between jobs, and she wants the MCP Inspector's OAuth bookkeeping to sit in a folder she controls. The file she is after is `oauth.json`. It holds the non-secret OAuth state: discovery metadata, PKCE verifiers, granted scope and public client ids. Entries are keyed by canonicalized server URL, and the file is written owner-only.

The web, CLI and TUI clients all resolve its path in the same order:

1. `MCP_INSPECTOR_OAUTH_STATE_PATH`
2. `<MCP_STORAGE_DIR>/oauth.json`
3. `~/.mcp-inspector/storage/oauth.json`, the default

Dara sets the first variable, which wins over the other two:

```
export MCP_INSPECTOR_OAUTH_STATE_PATH=/srv/ci/inspector/oauth.json
```

Moving this file does not move her tokens. Access tokens, refresh tokens and other secrets go to the Inspector's secret store, which is the OS keychain when one is reachable.